**Q: I figured I'd upload our customer names to Anthropic and get ZDR eligibility results back. Which endpoint does the matching?**

The matching isn't done through an endpoint. You compare your customers ("end customers") with Anthropic's zero data retention (ZDR) eligibility list on your own systems, and you don't send Anthropic their names for this check. Use your own tools or the matching script from your Anthropic account team.

The list is a CSV file with a header row and two columns, `legal_name` and `domains`. A company's domains are separated by semicolons, so split that column on `;`. Some companies have no domains, so your parser has to handle an empty value. Compare both the domain and the legal name of each end customer.